**Summaries that drop the corrections**

Kenji's internal IT helpdesk bot condenses long conversations with Claude, but the condensed version loses ticket IDs, retries fixes that already failed and ignores moments when an employee said "no, the other printer."

The session memory prompt in the Claude Cookbook recipe "Session memory compaction" (January 2026, Python, `claude-sonnet-4-6`) has Claude analyze the transcript inside `<think>...</think>` tags before writing its summary. Six questions guide the analysis:

```
<analysis-instructions>
Before generating your summary, analyze the transcript in <think>...</think> tags:
1. What did the user originally request? (Exact phrasing)
2. What actions succeeded? What failed and why?
3. Did the user correct or redirect the assistant at any point?
4. What was actively being worked on at the end?
5. What tasks remain incomplete or pending?
6. What specific details (IDs, paths, values, names) must survive compression?
</analysis-instructions>
```

Questions 2, 3 and 6 target Kenji's failed fixes, missed corrections and lost IDs.